Amara, an operations analyst, uses Cowork on her desktop to prepare a weekly summary. A skill enabled on her claude.ai account includes a line meant to run a shell command, yet the command's output never shows up. The rest of the instructions work fine.

This is expected. In a Cowork session on the desktop, the body of a skill synced from claude.ai behaves as a local skill's body does, with one exception: Claude Code swaps each `!` command line for the `disableSkillShellExecution` placeholder. The swap isn't specific to synced skills, because Claude Code does it for every skill a user supplies in that kind of session.

Copying the skill and supplying it herself therefore won't make the command run in Cowork. In a cloud, terminal, or VS Code session, a synced skill's `!` commands can run under the usual permission checks.